**Q: When Claude refuses a request, can the API retry it on another model for me, or do I have to write that loop myself?**

The API can do it. The feature is server-side fallback, currently in beta on the Claude API and on Claude Models on Google Cloud (Anthropic managed). You add a `fallbacks` field to your `beta/messages/create` request and send the beta header `server-side-fallback-2026-07-01`. If a safety classifier refuses the request, the API can retry it on a fallback model.

These models support it: `claude-fable-5-2`, `claude-mythos-5-2`, `claude-fable-5-1`, `claude-mythos-5-1`, `claude-fable-5`, `claude-opus-5-6`, `claude-opus-5-5`, `claude-opus-5`, `claude-sonnet-5-6` and `claude-sonnet-5-5`.